**A full working example of a Claude voice conversation**

A user speaks into the microphone and presses Enter to stop recording. ElevenLabs speech-to-text transcribes the audio, Claude streams a reply with the conversation history included, WebSocket-based text-to-speech voices it, and a custom audio queue plays it without gaps. The loop then continues with the next turn. All of this is built into one Claude Cookbook Python script, presented as production-ready and named `stream_voice_assistant_websocket.py`.